Restoring Claude API access after a key's end date has passed always means creating a new Developer API key. The old one can be deleted but not reactivated. A warning arrives first for keys that last 3 days or more: Anthropic emails the person who created the key ahead of the date. If the date goes by without a replacement, the symptom is that requests carrying the expired key fail with status 401 and the error `authentication_error`.